A model built from a drawing has to be traceable to that drawing and checked against it. In Claude for Manufacturing, a hand calculation from the drawing tests the bodies, bounding box and volume; each sketch dimension carries its view and zone; filleted edges are inspected afterwards to see that the intended ones changed; and "break all edges" turns into chamfers that cite the note. Together with extrude and hole/cut (through, blind or counterbored), these make up the six create-from-scratch operations that `cad-adapter.md` defines for `rfq-to-quote` step 7.